**Choosing a mode for a Claude Code script or SDK call**

When writing a script or an SDK call around Claude Code, first ask whether the run depends on hooks. If it doesn't, the recommended choice is bare mode, enabled with `--bare`, which starts faster because it skips configuration auto-discovery. For now the flag has to be passed explicitly. A future release will make bare mode what non-interactive `-p` runs use by default.

```bash
claude --bare -p "Summarize README.md" --allowedTools "Read"
```